# Who Draws the Pixels? SDK-Rendered and Self-Rendered Custom UI Compared

The Zoom plugin, a partner-built Claude plugin stored under `partner-built/zoom-plugin` in Anthropic's knowledge-work-plugins repository, includes a skill for the Zoom Meeting SDK on Windows. A decision guide in that skill sorts custom meeting interfaces into three options: SDK-Rendered, Self-Rendered, and a Hybrid that runs both together. All of them use Custom UI mode, enabled with `ENABLE_CUSTOMIZED_UI_FLAG`. The two basic options differ in who renders the video.

**SDK-Rendered (`ICustomizedVideoContainer`).** The SDK draws video into the application's window using Direct3D, while the application decides where each video element sits by calling `SetPos(RECT)`. The skill recommends this approach to a developer who simply wants a meeting window with a custom layout, or who plans to place their own toolbar and controls around the video. It is also the pick when development speed matters and the video pixels never need to be touched. The skill estimates implementation time in hours. The cost is that raw frames are unavailable, so custom filters are not possible.

**Self-Rendered (`IZoomSDKRenderer` plus raw data).** Here the SDK only decodes, handing over raw YUV420 frames for each participant, and the application renders them itself. The skill points developers here when video needs effects or filters, when the project is a custom rendering engine, or when full pixel control is required. Implementation is estimated in days. The application must convert YUV420 to RGB/BGRA for display, manage frame buffers and timing, and call `StartRawRecording()` before any frames flow.

The dividing question between the two is whether the application needs the pixels. A custom arrangement of video regions with surrounding controls does not require them, whereas a filter or an in-house rendering engine does.